A client service associate previewing a meeting document finds one holding listed only by a string of characters, with no fund name. She recalls last year's paperwork and asks why Claude did not simply fill in the likely name.

The alts-brief skill in Anthropic's Claude for Financial Advisors plugin explains the gap. According to the skill, iCapital, one of the alternatives platforms it reads, may identify a position only by an internal product id, without the fund name, manager or strategy. Claude is told not to infer any of those three, whether from the id, from a prior brief, or from knowledge of the manager. The skill's reason is stated directly: "a wrong fund name on a meeting document is worse than a missing one." The unnamed row is therefore intended, and the name has to come from Addepar, the advisor or an uploaded statement.